Your agreement with Anthropic, such as the Commercial Terms of Service and the Service Specific Terms, is the basis on which you can give your customers Claude with safety data held in your bucket or theirs. When planning a product around that arrangement, keep in mind that it's a beta capability. Its name is Enterprise Frontier Safeguards (EFS), here applied to the traffic of customers you serve rather than to your own team's work.